**Company rules plus one team's extras**

Nadia administers Slack for a retailer. She wants the assistant to follow a few house rules everywhere, while `#merchandising` gets extra guidance and a different model. She worries that customizing the channel will wipe out the house rules.

Claude Tag, Claude in Slack for Team and Enterprise plans, handles this through inheritance. On the **Channels** tab under **Claude's access** at `claude.ai/admin-settings/claude-tag`, selecting **Slack** changes how Claude works in every workspace and channel. Selecting a workspace or channel changes it in that one place.

A workspace or channel inherits what is set above it. Its own instructions and access add to what it inherits, so `#merchandising` keeps the house rules and gains its extras. The model works differently: the channel's own model replaces the inherited one. Nadia sets the rules on **Slack** and the rest on the channel's page.